Workspace geo, the Claude data residency setting for at-rest storage and endpoint processing, is fixed on Claude Models on Google Cloud (Anthropic managed). Each workspace on that platform uses `"us"`, and the value isn't configurable. The Claude Console leaves out the **Workspace geo** field for this platform. The fixed `"us"` value doesn't extend to model inference: those workspaces default to the `"global"` inference geo, so US-only inference needs `inference_geo: "us"` on each request.